Halfway through moving from Xero to NetSuite, a landscaping firm has both systems linked to Claude. The finance lead fears that a business summary will add the two sets of books together or silently choose the wrong one.

Anthropic's Small Business plugin covers this case in its business-pulse skill. The rule is: "Two ledgers connected: read both, total from one." The skill tells Claude to ask which ledger is the source of record, to state the answer in the report's Appendix, and to take the cash, revenue and AR (accounts receivable) totals from that ledger. The other ledger supplies only what it uniquely holds.

Claude asks because the skill treats ledgers as peers, with none taking precedence. If the finance lead names NetSuite, the totals come from NetSuite, the Appendix says so, and Xero contributes only what NetSuite lacks.